**Keyword and TF-IDF search in Cowork Memory**

Finding an earlier note or decision means searching the persistent memory that the Cowork Memory plugin keeps across Cowork sessions. Two kinds of search are available for this: keyword and semantic (TF-IDF). A user who asks "did we decide anything about Z" or "do we have any notes on X" is posing the kind of question these searches are intended for. The skill that performs them is `mem-search`.